**A tale of two features: one fits Claude's Message Batches API, one does not**

A language-learning company has two Claude features on its roadmap, and the team is checking both against the Message Batches API (`POST /v1/messages/batches`), which runs Messages API requests asynchronously for 50% of standard prices on all token usage.

**Feature one: a conversation tutor.** Learners type a sentence and watch the reply appear word by word. That display needs streaming, and a batch request can't set `stream`. Timing rules the batch route out as well, since most batches complete within 1 hour and may take as long as 24 hours. The tutor stays on direct Messages API calls.

**Feature two: example sentences for a 60,000-word dictionary.** Nobody reads the output until next month's release, so the wait is harmless and the halved token price applies to the whole job. One request per word gives 60,000 requests, below the ceiling of 100,000 per batch. The team still measures the payload against the other ceiling, 256 MB. It also checks the shared request template for `speed`, `fallbacks` and `max_tokens: 0`, which are as unavailable in a batch as `stream` is.

Two points enter the dictionary plan. First, results can be fetched for 29 days from the batch's creation, so they are copied into the company's database soon after the run and not left until release day. Second, words without a sentence are handled by outcome. An `"errored"` result with `invalid_request_error` is corrected before another attempt, an `"errored"` result of any other error type is treated as a server error and safely retried, and an `"expired"` result is resubmitted.